**Q: Am I reading this right that a Claude Managed Agents session tops out at 20 subagents?**

That number limits something else. Twenty is the maximum count of unique agents in the coordinator's roster, the `subagents.predefined_agents` list of a beta `multiagent_20261001` block. Each rostered agent can be spawned multiple times, so a roster with a single researcher can still have several researcher copies reading different sources in parallel, each in its own thread.

The limit on spawned work is separate: at most 25 child threads per session, idle ones included. If a long session needs more, archive finished threads. For jobs with a great many pieces, such as hundreds of documents, a dynamic workflow run is a better fit than spawning from the roster.